# Design note: a preflight check driven by Claude model metadata

**Goal.** Our document-processing service validates each job against the chosen Claude model before sending it, using data from the Claude API's List Models endpoint (`GET /v1/models`) instead of a hand-kept table.

**Size checks.** Input length is compared with `max_input_tokens`, the model's maximum input context window in tokens. The job's requested `max_tokens` parameter is compared with the model's `max_tokens` field, which is the highest value that parameter may take. Both fields are nullable, and the validator skips a comparison when the limit is `null`.

**Feature checks.** `capabilities` maps each capability name to details that contain a `supported` boolean. All known capabilities always have a key, so the validator reads the boolean and never tests whether a key exists.

| Job needs | Capability |
|---|---|
| Batch API | `batch` |
| Citation generation | `citations` |
| Image content blocks | `image_input` |
| PDF content blocks | `pdf_input` |
| Structured output, JSON mode, strict tool schemas | `structured_outputs` |

**Context management.** `capabilities.context_management` has an overall `supported` flag plus one entry per strategy: `clear_thinking_20251015`, `clear_tool_uses_20250919` and `compact_20260112`. Each strategy entry may be `null`. The validator checks the specific strategy a job uses, and our policy is to allow it only on an explicit true.

**Async tools.** A job is marked async if it includes the `wait_20261101` tool, sends a `tool_result` with `status` set to `running`, or delivers later results for the same tool call. Such jobs are blocked when `capabilities.async_tools.supported` is false, because that model would return a 400.